**I pointed `sshClientPath` at a non-Microsoft `ssh.exe` under Program Files and left `sshTransport` alone. Claude Desktop on Windows launches that program, so it must be making the connection, right?**

No. With `sshTransport` unset or `auto`, Claude Desktop uses its built-in SSH client when `sshClientPath` names a client that isn't Microsoft OpenSSH 9.4 or later and the path doesn't start with `%LOCALAPPDATA%\`. You still see the program run because the app uses it to read the user's SSH configuration and to run the SSH remote session's terminal.

For a client that isn't Microsoft's to make the connection, `sshTransport` must be `system-openssh`. That option needs Claude Desktop 3.6556.1 or later, has further folder and version conditions, and is only for devices with one user.